A university IT administrator returns from a month of leave and wonders which label categories colleagues added for the organization's projects while he was away. He would like the recent ones at the top so he can stop reading once he reaches names he recognizes.

The Claude API's beta List Project Tag Keys endpoint fits this. A tag key is the named half of a project tag, with its own list of values, and this call lists the tag keys belonging to the organization:

```
GET /v1/organizations/apps/project_tag_keys
```

The results come back newest first, so the keys created most recently lead the list and the oldest ones sit at the end. The path has no identifier to fill in, because the call covers the organization's tag keys as a whole. It is documented on the Apps page of the beta organization reference.